The read timeout on a load balancer or ingress that fronts a self-hosted Claude Managed Agents server on Kubernetes is really two settings. The default read timeout is 2 minutes. Git requests get 10 minutes, applied to every path that matches `^/cma-[a-z]+/git/`. Two response rules belong in the same configuration: pass each response through without buffering it, and never store a response in a cache. These settings go on the component that terminates TLS in front of the `cma-server` Service.